Weeks ago, Aiko asked Claude to prepare a summary of her sales team's Slack messages every weekday at 8 AM. Her first meeting has moved earlier, and she can't remember where the recurring job lives.

What she set up is a scheduled task, a task that Claude runs on a schedule in the unified Claude experience, where chat and Claude Cowork share one conversation. She can edit it on the web or in Claude Desktop, and there are three ways to reach it:

* Select **Scheduled** in the left sidebar.
* Select **Scheduled** under **Explore**.
* Go to claude.ai/scheduled-task.

Aiko doesn't see **Scheduled** in her left sidebar, so she looks under **Explore** and selects it there. Then she opens the Slack summary task to edit it.